**Docs and Slides capabilities (Claude Enterprise custom roles)**

Docs and Slides are two separate capabilities that a custom role can grant on Claude Enterprise plans. Docs lets members create docs with Claude Docs. Slides lets them create slide decks with Claude Slides. Neither one is needed for opening shared material: a member without Docs can still open docs shared with them, and a member without Slides can still open shared decks. Both affect only members whose role is set to "Custom."